`client.beta.organization.spend_limits.increase_requests` groups the Python SDK's beta methods for Claude Enterprise spend limit increase requests, which are members' asks for a higher limit. Its `.approve` and `.deny` methods resolve a pending request, and each returns an object with `id` and `status`. Both accept `suppress_notification=True`, which withholds the email that Anthropic sends the member by default. They need an Enterprise Admin API key with `write:spend_limits`.

```python
client = anthropic.Anthropic()
increase_requests = client.beta.organization.spend_limits.increase_requests

# Either approve...
result = increase_requests.approve(
    "slir_01AbCdEfGhIjKlMnOpQrSt", amount="75000", suppress_notification=True
)
# ...or deny:
# result = increase_requests.deny("slir_01AbCdEfGhIjKlMnOpQrSt", suppress_notification=True)

print(f"{result.id}: {result.status}")
```